**My understanding is that the WeTransfer plugin for Claude exposes just one tool. Correct? What's it called?**

Correct. The WeTransfer plugin's page in the Claude marketplace lists a single tool, meaning an action that the assistant can call, and its name is `send_files`. The plugin's purpose is to send files from a chat through your own WeTransfer account, either returning a shareable download link or having WeTransfer email the transfer to recipients. The listing also states that the assistant only ever gets permission to send files on your behalf.